December 16, 2026 was the day most users lost access to Anthropic's separate desktop application for scientific work; Enterprise users kept it until January 8, 2027. Not yet having the replacement available didn't push either date back. The application was the standalone Claude Science app, and the product was relocated rather than discontinued. A researcher who looks for it today finds Claude Science inside Claude, at claude.ai/science.